Rafael, a senior analyst, expects his report on a newly covered stock to run long. He worries about pages of unbroken text and asks whether he may go past the standard set of exhibits.

He may. Step 4B of Task 4 in the initiating-coverage skill, part of Anthropic's financial-services repository, optionally adds 1-10 charts to the 25 required ones. That brings the total to 26-35. The skill gives two reasons for the extras: they provide additional visual storytelling, and they help achieve the "1 chart per 200-300 words" density target in Task 5. The additions are picked from a fixed list of ten, chart_19 through chart_27 plus chart_35. Because the step is optional, stopping at the 25 required charts still fits Task 4's stated output of 25-35 chart files.